A business journalist is building a timeline of when big drugmakers started working with AI models. For one company, he needs the starting year and the reasons it picked its vendor, and he worries about confusing the first use with a later company-wide deal.

For Bristol Myers Squibb (BMS), the starting year is 2023. Anthropic's customer case study "Speeding up new medicine discovery" says BMS began using Claude that year and gives two reasons for selecting Anthropic's models: their large context windows and their high-quality reasoning. The company-wide decision came later, in May 2026, when BMS selected Claude Enterprise as its AI platform. The journalist's timeline therefore needs two separate entries, with 2023 marking the first use of Claude at BMS.